**I want a CI test asserting that the API's plugin metadata equals what's in each `plugin.json`. Any reason that would be flaky?**

Two reasons. First, a plugin synchronized from Git also has an entry in `marketplace.json`, the file that lists the marketplace's plugins. That entry sets the plugin's `name`, and it can set `displayName`, `description`, and `version` as well, so the Claude Enterprise Plugins API can return values that differ from the plugin's own `plugin.json`.

Second, the API's `description` can be the full description of one of the plugin's skills instead of the manifest's. It can then differ from `.claude-plugin/plugin.json` in the files you download, and it can be longer than the 500 characters that an uploaded manifest allows.